**Glossary: three tools for the long-running Claude task**

**Task budget.** A token allowance on Claude Platform that covers a whole agent loop rather than one response. Every request in the loop spends from it, and the model sees the remainder count down, which lets it pace itself. *Suited to:* unattended loops. *Limitation:* tokens are not seconds, so the budget restrains elapsed time only indirectly, and as a signal it does not hold when a call stalls.

**Cap on calls.** A maximum number of calls per task, enforced by your own application code and invisible to the model. It is a blunt way to halt a loop that would otherwise never finish. *Suited to:* workloads where looping is the risk. *Limitation:* on its own it cuts the task off with no answer. The remedy is a **last-call message**, sent on the turn before the cap, which tells the model that its next call is its last so that it uses that call to answer. Check the target model's migration guidance before adding one: some models read harness text inside or straight after a tool result as a possible prompt injection.

**Hedged request.** A second attempt at the same Claude API task, launched when the first has not finished by a chosen deadline. The application keeps the attempt that completes first. *Suited to:* operations that are safe to run twice, and no others. *Limitation:* cost. A task that crosses the deadline is billed for the extra attempt, though for less if the slower attempt is cancelled, and the added spend grows as a larger share of tasks cross it.